**Total beginner here. How do I sign up for Claude, and where do I find my chats afterwards?**

Creating a Claude account takes three steps:

1. Go to claude.ai.
2. Select **Continue with Google**, or enter your email address.
3. Follow the prompts to complete registration.

A Google account is therefore optional, since an email address works too. After you register, claude.ai is also the place to start a new chat or get back to the chats you already have. One exception applies: if you use Claude for Government, your agency's administrators set up your access, and you don't need to create an account yourself.